**Three Ways Lukka Prediction Markets Data MCP Organizes Its Data**

Lukka Prediction Markets Data MCP, a connector that brings prediction market data to Claude, organizes that data at three levels: events, markets and venues. A venue is a platform on which markets are listed, such as Kalshi or Polymarket.

| Level | Mechanism | What it provides |
|---|---|---|
| Event | PMCS hierarchy | Navigation by subject matter |
| Market | Embedding-based similarity | Related markets on the same underlying question |
| Venue | Venue attributes | Lukka VASP identifier, classification, jurisdiction, quality grade |

PMCS stands for Prediction Market Classification System. Its broadest level is the category, and it narrows through supersector, macrosector and midsector until it reaches the subsector. A user who browses by PMCS follows the subject of an event and does not depend on venue-specific tags.

Similarity answers a different need. Where PMCS places an event in a hierarchy, embedding-based similarity brings up markets related by their underlying question. Embeddings are numerical representations that allow content to be compared.

Venue attributes describe the platform itself. Every venue has a Lukka VASP identifier, which is the identifier Lukka attaches to it, plus a classification, a jurisdiction and a quality grade.

The connector's listing names 12 tools. Several of the eleven that begin with `prediction-markets___` have names echoing these themes: GetPMCSstats, GetPredictionMarketsTaxonomy, GetSimilarMarkets and GetExchanges. The remaining seven with that prefix are GetMarketNews, GetMarketOverview, GetMarketRecap, GetOpenInterest, GetPredictionMarketTotalVolume, GetPredictionMarkets and GetPriceHistory. The twelfth tool, which has no such prefix, is `x_amz_bedrock_agentcore_search`.